# Worked example: a Valibot tool run to completion

This example uses the Anthropic TypeScript SDK to define a weather tool with Valibot and let the beta tool runner call it for `claude-sonnet-5-6`. The variable `anthropic` is the SDK client.

Valibot is one of the libraries that implement Standard Schema, along with ArkType, Zod, Effect Schema and others, so the matching helper is `betaStandardSchemaTool`. The Valibot object is wrapped in `toStandardJsonSchema`, which comes from the separate package `@valibot/to-json-schema`.

```ts
import { betaStandardSchemaTool } from '@anthropic-ai/sdk/helpers/beta/standard-schema';
import * as v from 'valibot';
import { toStandardJsonSchema } from '@valibot/to-json-schema';

const weatherTool = betaStandardSchemaTool({
  name: 'get_weather',
  inputSchema: toStandardJsonSchema(
    v.object({
      location: v.pipe(v.string(), v.description('The city and state, e.g. San Francisco, CA')),
      unit: v.optional(v.picklist(['celsius', 'fahrenheit']), 'fahrenheit'),
    }),
  ),
  description: 'Get the current weather in a given location',
  run: async (input) => {
    return `The weather in ${input.location} is ${input.unit === 'celsius' ? '22°C' : '72°F'}`;
  },
});

const runner = anthropic.beta.messages.toolRunner({
  model: 'claude-sonnet-5-6',
  max_tokens: 1000,
  messages: [{ role: 'user', content: 'What is the weather in San Francisco, CA?' }],
  tools: [weatherTool],
});

const finalMessage = await runner;
```

If you swap in a schema that lacks `~standard.jsonSchema`, add the helper's `jsonSchema` option, exactly as `betaStandardSchemaOutputFormat` requires.

The call to `toolRunner()` hands back a `BetaToolRunner`. Here `model`, `max_tokens` and `messages` are standard message parameters, and the runner takes all of those apart from `compaction`. It adds three of its own: `tools`, typed `Array<BetaToolUnion | BetaRunnableTool>`, the optional number `max_iterations`, and `thread`, typed `thread?: false`.

The last line needs no loop. A `BetaToolRunner` can be awaited directly, and doing so has the same effect as `await runner.runUntilDone()`. That method reads the stream eagerly, waits for the conversation, and resolves to the final assistant message.